**Checking usage during the Cowork and chat rollout**

Two Claude accounts on the same plan might have their usage measured a little differently for now, if one has the experience that combines Claude Cowork and chat and the other doesn't yet. This can happen while the staged rollout to Pro, Max, and Ultra plans is under way; Team and Enterprise plans get the combined experience where Chat and Cowork unified is turned on. To see current usage, open Settings > Usage.